Async tool output, the text that a background tool returns in a Claude Messages API loop, can carry content from outside the developer's control. A real test log is one example, and such output should be treated as untrusted. Tools that take a risky step, a deploy or a payment for instance, call for separate care. Anthropic's async tools guidance covers these cases under "Treat tool output as untrusted" and "Handle async tool output safely".